An escape-room company runs one Python application that generates hints with Claude and talks to booking and door-lock services. The same HTTP library appears all over the codebase, and the owner would like to reach the `anthropic` Python SDK 1.x without touching each import.

SDK 1.x replaced `httpx` with its maintained fork, `httpx2`, and that package offers a process-wide switch. After `httpx2.alias_httpx()` runs, `import httpx` yields `httpx2` and `import httpcore` yields `httpcore2`, so nothing else needs editing for this change.

```python
# first lines of the entry point
import httpx2

httpx2.alias_httpx()
```

Two rules are strict. The call has to happen before anything imports `httpx` or `httpcore`, or it raises `RuntimeError`. It is also for applications only: a library must never put it on its import path for its users, and should edit its imports instead. The hint service is an application, so it qualifies.